**Choosing between one import and two for `anthropic` 1.x**

How a Python module adapts to version 1.x of the Claude API SDK depends on what else it does with `httpx`. Where it also talks to other services, both libraries are imported, and only objects destined for the SDK use the `httpx2` fork:

```python
import httpx
import httpx2
from anthropic import Anthropic

other_service = httpx.Client()
client = Anthropic(timeout=httpx2.Timeout(60.0, connect=5.0))
```

Where the SDK is the only consumer, calls like `httpx.HTTPTransport(retries=1)` can stay exactly as written, and the whole migration is the alias `import httpx2 as httpx`.